Connectors in Claude Cowork let Claude work directly with a user's systems. The user adds one connector for each tool that Claude should use, so a sprint retro that draws on Linear and Slack calls for a Linear connector and a Slack connector. Permissions and access stay under the user's control. Claude is more powerful when it is connected this way and can work in those systems directly.